**Q: New to Claude here. It made a visual to explain a concept, and I assumed it was a flat picture like a screenshot. Is it just something to look at?**

It's more than a static picture. Claude generates its in-chat diagrams, charts, and interactive visuals using HTML and SVG, and because of that you can interact with them directly in the conversation.

They differ from what an image-generation tool produces, since Claude doesn't generate photos or illustrations the way those tools do. What Claude builds is meant to assist with your understanding, and you can also ask follow-up questions about it or have Claude adjust it. These visuals are in beta on Claude web and desktop.